Users of a study app watch answers from Claude Fable 5 appear word by word. When a safety check blocks a turn, the app closes the connection and opens a second one to Opus 4.8, and its developer is tired of stitching the two together.

With the refusal-fallback middleware from the Anthropic Python SDK, one stream is enough. Enter the fallback state and the beta stream in the same `with` statement:

```python
from anthropic import Anthropic, BetaFallbackState, BetaRefusalFallbackMiddleware

client = Anthropic(
    middleware=[BetaRefusalFallbackMiddleware([{"model": "claude-opus-4-8"}])],
)
state = BetaFallbackState()

with (
    state,
    client.beta.messages.stream(
        model="claude-fable-5",
        max_tokens=1024,
        messages=[{"role": "user", "content": "Hello, Claude"}],
    ) as stream,
):
    for event in stream:
        if event.type == "text":
            print(event.text, end="", flush=True)
    final = stream.get_final_message()
print(f"\nserved by: {final.model}")
```

On a refusal, the middleware splices the fallback model's events onto the stream that is already open, so the loop keeps printing. The final message's `model` names the model that served the turn. Server-side `fallbacks` and this middleware are mutually exclusive.